A weather-modeling service for farmers has a race in its code. Its forecast job reports partial output, the app sends that to Claude, and the complete forecast lands while the request is still in flight. The developer's idea is to append a second `user` message straight after the first.

That doesn't work with async tools on the Messages API, where one call gets a `tool_result` with `status: "running"` and further results later. Two results for the same call need a response from Claude between them. The API merges consecutive `user` messages, so a second one doesn't separate the two results.

Store the finished forecast until the in-flight request returns. Add Claude's response to `messages`, then put the forecast in the `user` message that follows, as a `tool_result` block with the original call's `tool_use_id`.